A product manager at an online bookshop hears that the server side of the store may need replacing. Before the planning meeting, he asks whether anyone has done such a job quickly with an AI coding tool, and what made that speed possible.

One reported case appears in a Code with Claude session description on claude.com. It says the talk by the founder behind Elisa, a project that won a Claude Code hackathon, covers "a full backend rewrite in one evening because the boundaries were right." The description credits the short timeline to the codebase's boundaries being correct. The rewrite is one of three items it lists under the theme of keeping Claude Code architecturally coherent at about 10,000 lines per day. For the meeting, the manager can cite it as one founder's case and ask his engineers whether their own codebase's boundaries are right.